Covered Models are subject to restrictions, but apart from that caveat, having Claude set its own reasoning per request is eligible for zero data retention (ZDR). Its status is stable on Microsoft Foundry, on Claude Models on Google Cloud whether Google managed or Anthropic managed, on Amazon Bedrock along with the bedrock-runtime variant, on Claude Platform on AWS, and on the Claude API. The feature in question is adaptive thinking.